Six prefixes, namely `alerts`, `dashboards`, `discovery`, `insights`, `log-search` and `rules`, organize 19 tools that let Claude work in a Sumo Logic environment. Each of those names joins its prefix to an action with three underscores, as in `alerts___alertsSearch`. Adding `x_amz_bedrock_agentcore_search` brings the total to 20, which is the full tool list of the Sumo Logic plugin in the Claude marketplace.